**`block_binding` and Claude Sonnet 5.5's `"between_tools"` mode**

`block_binding` is not accepted together with the thinking type `"between_tools"`, which replaces `"disabled"` on Claude Sonnet 5.5; the Claude API answers that combination with a 400. As a result, `drop_block` (dropping `thinking` blocks whose preceding history was edited) cannot be used in this mode. Two approaches remain: keep the history append-only, or strip the thinking blocks from the edited turn onward. On a request that gets no error, the preserved-thinking beta header by itself still lists the blocks that failed as `thinking_mismatch_allowed`.